When the default set of read permissions is not what an organization wants the local Microsoft 365 connector to request from Microsoft Graph, an administrator of Claude Desktop on 3P can name the delegated scopes explicitly. They go in the optional `scope` field of the connector's `managedMcpServers` entry, and the list replaces the default set. Format matters: writing a plural `scopes` key with a JSON array makes the app reject the entry. Join the scope names with spaces into one string instead:

```json
"scope": "User.Read Files.Read.All Sites.Read.All offline_access"
```